Saving a secret itself in your organization's settings, or signing in to a service there with OAuth, means that Anthropic stores the secret. Credentials saved this way in a bundle (a named set of access) under **Organization settings > Claude Tag** are one of three sources for the self-hosted Agent Proxy, the public beta proxy that attaches credentials to self-hosted Claude Code sessions' requests. Another is a YAML secrets file kept on the proxy's machine, where a claude.ai credential points to an entry through a secret reference. The third is the proxy's own cloud identity on AWS or Google Cloud.